**Code review: a GitHub Actions step that fires a Claude Code routine**

The step under review calls the experimental routine fire endpoint when CI fails. A routine is a saved, unattended configuration in Claude Code on the web, and the endpoint starts a new run of it.

```yaml
- if: failure()
  env:
    ROUTINE_FIRE_URL: ${{ secrets.ROUTINE_FIRE_URL }}
    ROUTINE_FIRE_TOKEN: ${{ secrets.ROUTINE_FIRE_TOKEN }}
  run: |
    curl -X POST "$ROUTINE_FIRE_URL" \
      -H "Authorization: Bearer $ROUTINE_FIRE_TOKEN" \
      -H "anthropic-version: 2026-10-21" \
      -H "Content-Type: application/json" \
      -d "{\"text\": \"CI failed: $GITHUB_WORKFLOW run $GITHUB_RUN_ID on $GITHUB_REF\"}"
```

**Secrets.** Approved. Adding an API trigger in the Claude Code web UI yields the complete URL together with the token, and storing the pair as secrets is what most integrations do.

**Required headers.** Both are present: `Authorization` and `anthropic-version`. The value `2026-10-21` is valid. Every API version from `2023-06-01` onward is accepted, and the endpoint behaves identically under each one.

**Content type.** `Content-Type: application/json` belongs here because the request sends a body. A request without a body could omit it.

**Beta header.** One commenter asked for `anthropic-beta: experimental-cc-routine-2026-04-01`. No change is needed, since the endpoint accepts requests whether or not they carry that header.

**Message format.** Another commenter proposed putting a JSON object with workflow, run, and ref keys inside `text` so that the endpoint would split it into fields. The endpoint does not parse `text`. The value is freeform, and a structured payload placed there reaches the routine as a literal string. The plain sentence in the step can stay.